**List Memory Stores on Google Cloud (Anthropic managed)**

On Google Cloud (Anthropic managed), the beta List Memory Stores endpoint is reached through `claude.googleapis.com`. The URL contains the project, the location `global` and the workspace ID, followed by `/invoke/v1/memory_stores`. Authentication is a bearer token printed by `gcloud auth application-default print-access-token`, and the version and beta headers accompany it.

```bash
curl https://claude.googleapis.com/v1/projects/$ANTHROPIC_GOOGLE_CLOUD_PROJECT/locations/global/workspaces/$ANTHROPIC_GOOGLE_CLOUD_WORKSPACE_ID/invoke/v1/memory_stores \
    -H 'anthropic-version: 2026-10-21' \
    -H 'anthropic-beta: agent-memory-2026-07-22' \
    -H "Authorization: Bearer $(gcloud auth application-default print-access-token)"
```